**I've always written allowlists like `*.example.com` or `https://example.com`. Managed Agents rejects both. What format does it want?**

It wants the plain hostname, `example.com`. The `allowed_domains` and `blocked_domains` lists on the Claude Managed Agents `web_search` and `web_fetch` tools refuse these four forms:

- A scheme, as in `https://example.com`
- A port, as in `example.com:443`
- A wildcard, as in `*.example.com`
- A path on a `web_fetch` domain, as in `example.com/*`

All four should become `example.com`. Losing the wildcard costs you no coverage, since a listed domain already matches its subdomains. The `*.` prefix may look familiar from a cloud environment's `allowed_hosts` networking list, where an entry matches one exact host unless it begins with `*.`. The per-tool domain lists do not use that syntax.